A Claude Code plugin under development can fail to load with an error saying its dependency is not installed, even though it loaded against a local copy earlier. This happens when the dependency has never been installed from its marketplace and the new session was launched without pointing at the local copy. Two fixes work: install the dependency from its marketplace, or relaunch with the dependency's `--plugin-dir` flag, as in `claude --plugin-dir ./my-dependency --plugin-dir ./my-plugin`.